# Decision guide: where to set an OpenTelemetry collector for Claude for M365

The place where an administrator names a custom OpenTelemetry collector for the Claude for M365 add-in decides what content the collector receives.

**No custom collector.** Traces and logs go to Anthropic. The add-in first discards each field that is missing from an allowlist, which keeps out conversation text, document contents, file names, and the names of connectors and their tools.

**A collector that should see prompts and tool activity.** Any of four places gives this result:

- the claude.ai admin console
- the add-in's manifest
- Entra ID claims
- the organization's bootstrap endpoint

A collector set in one of these receives prompt content along with tool inputs and outputs. This path bypasses the allowlist filter on purpose.

**A collector that should see selected content only.** Name it in an administrator-managed settings document, such as the one delivered by the Enterprise Admin Console. The collector then gets only the kinds of content the document selects. If the document selects none, the collector gets no conversation content and no tool content.

**What no placement changes.** Loaded collector settings redirect traces and logs exclusively to the collector, but metrics still reach Anthropic. Metrics are cleaned by a different method than traces and logs: the add-in removes a list of fields, and file names and connector names are on that list.

**A timing caveat for the claude.ai admin console.** A collector set there takes effect only once it has loaded. Before that, and from a failed read of it until a later read succeeds, traces and logs are sent to Anthropic through the allowlist filter instead of to the collector.